Trimming history right after a summary arrives is unsafe if an async tool call is unfinished. With beta threshold compaction in the Claude API, a call is running at the `compaction` block when its latest earlier `tool_result` has `status: "running"`. In that situation, return the block normally and leave all the original messages ahead of it in place, including after the call completes. The API needs them to match subsequent results to their call, and a request without them fails with the `unexpected tool_use_id` error.